Someone has inherited a Claude-powered invoice reader for a freight broker and is asked to prove that a model migration won't hurt it. The repository is large and she doesn't know what to test against.

Building an eval (inputs, a runner and a grader) begins with locating the flow's entry point: the function, endpoint or script that takes a user input and produces the output that matters. For her, that is whatever code accepts an invoice and returns the extracted result.

She reads enough of it to learn five things: the model, the provider being called, the system prompt, the tools, and the form of the output. The provider may be the first-party Anthropic API, Claude Platform on AWS, Amazon Bedrock, Vertex AI or Foundry. The output may be text, JSON, a tool trajectory or a file.